**Questions and answers: what policy-monitor flags in assessments and vendor reviews**

These answers describe sweep mode in the `policy-monitor` skill of the ai-governance-legal plugin, published in anthropics/claude-for-legal. A sweep compares saved work product with a company's AI policy.

*Which problems does Claude look for in an AI Impact Assessment (AIA)?*
The skill names four. The use case may be absent from the use case registry. It may have been approved with conditions that the policy does not reflect. A vendor may have been added that the policy does not cover. An automated decision may have been deployed where the policy implies human oversight.

*Which vendor reviews are read?*
Vendor AI reviews that were signed or approved.

*What does Claude take from them?*
It extracts the added vendor and the agreed data use terms. It also extracts any AI-specific provisions that were accepted even though they differ from the standard positions stored in `~/.claude/plugins/config/claude-for-legal/ai-governance-legal/CLAUDE.md`.

*What makes a vendor review worth flagging?*
One trigger is a vendor whose data use terms the policy should reference. The skill's sample wording for such a reference is "we use third-party AI services and ensure they do not train on our data". The other trigger is an approved deviation from a standard position that the policy implies the company holds.

*Does every flag mean the policy is wrong?*
No. Where the policy is silent and nothing conflicts with it, the gap is classed as an ADVISABLE update. The practice can be defended without a change, and it is cleaner with one. The skill still treats such an update as important if the practice touches external parties or creates a reasonable expectation.